A wedding-venue marketplace has a PHP storefront and a C# back office, and both create agents that should use only a few tools from a calendar server. The shared design note is written in snake_case JSON, so each team needs a translation.

In Claude Managed Agents (beta, header `managed-agents-2026-04-01`), the `mcp_toolset` settings for a Model Context Protocol (MCP) server are named per SDK. Java and PHP write `default_config` as `defaultConfig` and `permission_policy` as `permissionPolicy`. C# and Go use `DefaultConfig`, `PermissionPolicy`, `Configs`, `Enabled`, `Name`, `Type` and `Tools`.

To disable all tools by default, the PHP team sets `defaultConfig.enabled` to `false`, and the C# team sets `DefaultConfig.Enabled` to `false`. Each then enables the wanted tools in `configs` (PHP) or `Configs` (C#).